To free up an agent's context space and attention, builders can take the things it must do on every run out of the prompt and hardcode them as guardrails in its harness (the supporting setup of memory, tools, skills and guardrails). The agent no longer has to think about those steps and can focus where it thrives, according to Jack Hayford of Outtake. The underlying trade-off, that prompts offer flexibility and hardcoding where possible brings stability, is a lesson Outtake's team drew from building its Claude-based autonomous cyber investigator, the Recon Agent.